Claude Duet, Anthropic's proactive agent for work, has its important actions checked in advance by a classifier. The classifier is a separate safety system that confirms the action Claude Duet is about to take is in line with what the user asked for. Anthropic says it is the same safeguard that protects Claude and Claude Code. Users can delete their history or reset what Claude Duet remembers, and it asks before it learns their writing style.